At a ticketing company, new Claude API keys are supposed to live in a named project workspace, and a small checker flags any left in the catch-all one. Its test was "`workspace_id` is `null`", which stops working on API version `2026-10-21` because that field is removed from Admin API key responses.

The replacement compares real IDs. First, call List Workspaces with `include_default=true` and take the workspace named `"Default"`; its ID is the Default Workspace's ID. Then compare each key's `scope.workspace_id` with it:

```python
in_default = key["scope"].get("workspace_id") == default_workspace_id
```

Using `.get` covers keys scoped to the organization, whose `scope` is `{"type": "organization"}` with no `workspace_id`. The new check is also narrower than the old one: under `2023-06-01`, a `null` value matched organization keys as well as default-workspace keys.